**Q: I remember roughly what the other side said in an email but don't have it handy. How will the demand-draft skill handle quoting it in the letter?**

It won't quote it. The demand-draft skill in the claude-for-legal litigation-legal plugin tells Claude never to put quotation marks around words attributed to the counterparty, their counsel, a witness or any document unless it has the exact passage. Claude is told to paraphrase instead and add a placeholder:

```
Your [date] email stated X [verify exact quote — email cite pending].
```

Every `[verify exact quote]` must be flagged in the reviewer note before the letter leaves. The skill's reasoning is that the counterparty will test every quoted line, and that a misquoted contract provision is the fastest way to lose credibility with opposing counsel on the first round.